Rushing before a flight, Mateo typed two-word answers into several fields while submitting his wine-cellar server to the Claude Connectors Directory. On the last screen a notice points at them, and he assumes only he will ever see it.

That screen is the Review and submit step of the developer portal at claude.ai/directory/manage. It shows everything he has entered for a final check. Quality warnings, such as those for very short answers, appear there, and they are shared with the review team alongside the submission.

Mateo decides to expand the thin answers first. Progress saves automatically in the browser, so within the same browser session he returns to the earlier steps, rewrites the fields without losing other work, and comes back to submit.